**Q: Porting from the Claude API to a cloud provider. Does the shortest cacheable prompt length depend on where the model is hosted?**

The minimum follows the model. Claude's per-model minimum cacheable prefix lengths apply on every platform where that model is available, so Opus 4.8's 1024 tokens or Haiku 4.5's 4096 tokens travel with the model.

Amazon Bedrock deserves an extra check. For Bedrock, Anthropic's docs also refer you to AWS's prompt caching documentation for three things: the per-model minimums, the failure behavior, and the names of the usage fields. If your monitoring reads a field such as `cache_creation_input_tokens` to spot prefixes that didn't cache, confirm the field name in the AWS documentation before you reuse that code on Bedrock.